`onUserLeave` is a user event in the Client View of the Zoom Meeting SDK for Web, and its `data.reasonCode` identifies why the user left. The values are 0 OTHER, 1 HOST_ENDED_MEETING, 2 SELF_LEAVE_FROM_IN_MEETING, 3 SELF_LEAVE_FROM_WAITING_ROOM, 4 SELF_LEAVE_FROM_WAITING_FOR_HOST_START, 5 MEETING_TRANSFER, 6 KICK_OUT_FROM_MEETING, 7 KICK_OUT_FROM_WAITING_ROOM and 8 LEAVE_FROM_DISCLAIMER.

```javascript
ZoomMtg.inMeetingServiceListener('onUserLeave', (data) => {
  console.log('User left:', data);
});
```